**I'm streaming Claude's thinking and getting `thinking_delta` events, but the `thinking` field in all of them is an empty string. Is something broken?**

Check the `display` setting for thinking first, since it determines what these Claude Messages API events contain. Under `display: "omitted"`, empty strings are expected: every `thinking` block still streams at least one `thinking_delta` event, and all of them have an empty `thinking` value. Under `display: "summarized"`, the events deliver a summary of the thinking:

```json
{
  "type": "content_block_delta",
  "index": 0,
  "delta": {
    "type": "thinking_delta",
    "thinking": "Let me solve this step by step..."
  }
}
```

On Claude Opus 5.6 and Claude Sonnet 5.6, a block's summary, if it gets one, comes only after its thinking ends.